Thinking mode and default effort both differ between Claude Opus 4.5 and Claude Opus 5.6. The older model offers extended thinking, the manual mode that uses `budget_tokens`, and its effort parameter defaults to `high` on the Claude API. Claude Opus 5.6 instead runs adaptive thinking, always on. In that mode the model chooses how much to think, and effort steers the choice. Its Claude API default for effort is `medium`.